After moving every project into its own space, the lead engineer of a language-learning app wants to tidy up the Claude Console. One original space remains. She tries to rename it "Old", then to remove it, and finally looks for a list of people to take out of it. None of the three works.

That space is the default workspace. Workspaces organize API usage within a Claude Platform organization, and every organization has a default one. It cannot be renamed, archived, or deleted, so the cleanup has to leave it in place under its existing name.

The missing list is also by design. The default workspace has no member list of its own, because access to it follows each member's organization role. To understand who can reach it, she looks at organization roles. Assigning members individually is something she does in the additional workspaces she created.